**Keeping benchmark scores comparable across Claude models**

To compare several models on an agentic search benchmark, the model that grades the answers should stay the same from run to run while only the model being evaluated changes. The Claude Cookbook's Messages API harness of June 25, 2026, written in Python, follows this rule. It evaluates `claude-sonnet-5-5` and always grades with `claude-opus-4-6`, stored in the constant `GRADER_MODEL = "claude-opus-4-6"` next to `MODEL = "claude-sonnet-5-5"`.